`docker compose up --build -d`, run in the new archive's `compose` directory, builds and starts the upgraded stack of self-hosted Claude Managed Agents on Docker Compose. It's the step after the old stack has been stopped. Put that directory's full path in place of `<new-directory>`:

```bash
cd "<new-directory>" && docker compose up --build -d
```

The command waits until your server is healthy. As the new release comes up, it migrates the database, meaning it changes the schema, and only then starts the server.